Unlinking a Linked billing customer from a shell, authenticated as your operator service account, takes one cURL command. Set `ANTHROPIC_AUTH_TOKEN` to that account's access token first, since it's sent as the bearer credential.

```bash
curl https://api.anthropic.com/v1/user_profiles/uprof_01HV9Z/unlink \
  -H "authorization: Bearer $ANTHROPIC_AUTH_TOKEN" \
  -H "anthropic-version: 2026-10-21" \
  -H "anthropic-beta: user-profiles-search-2026-08-30" \
  -H "content-type: application/json" \
  -d '{"oauth_app_id": "clid_01ABcDeFgHiJkLmNoPqRsTuV"}'
```

The path names the customer's user profile, the JSON body names your app by client ID, and the `anthropic-beta` header is required. The target is the Claude API unlink endpoint of the Claude Platform OAuth beta.